# Design note: an inventory row for each Managed Agents agent on Amazon Bedrock

**Goal.** Our internal dashboard shows one row per agent. Given an agent ID, the job calls Get Agent (Amazon Bedrock), a beta endpoint of the Claude API, with `GET /anthropic/v1/agents/{agent_id}`. Each call retrieves a single agent, so the job makes one request per ID.

**Available fields.** The example 200 response contains `id`, `archived_at`, `created_at`, `created_by`, `description`, `execution_identity`, `mcp_servers`, `metadata`, `model`, `multiagent`, `name`, `resource_arn`, `skills`, `system`, `tools`, `type`, `updated_at` and `version`. The value of `type` is `"agent"`. In that example `archived_at`, `multiagent` and `resource_arn` are `null`, so the parser has to accept `null` for them.

**Model columns.** The `model` field is a nested object, which we flatten into four columns:

| Column | JSON location | Example value |
|---|---|---|
| Model | `model.id` | `us.anthropic.claude-sonnet-5-5` |
| Effort | `model.effort.type` | `low` |
| Inference geography | `model.inference_geo` | `inference_geo` |
| Speed | `model.speed` | `standard` |

Effort needs one more level of lookup than the others because `effort` is the object `{"type": "low"}` and not a bare string.

**Skills column.** `skills` is an array. The entry in the example is `{"path": "/workspace/skills", "type": "sandbox_path"}`, so for an entry of type `sandbox_path` the dashboard prints the `path`. The job stores each entry's `type` next to the path, and it keeps the full JSON response alongside the flattened row for the fields that have no column.